# Code review: a self-hosted Agent Proxy behind a load balancer

A team runs the self-hosted Agent Proxy for Claude Code behind a load balancer that terminates TLS and adds an `X-Forwarded-User` header. They submitted these environment variables:

```bash
SELF_HOSTED_AGENT_PROXY_CA_FILE=/etc/agent-proxy/ca.pem
SELF_HOSTED_AGENT_PROXY_LISTEN_ADDR=:8081
SELF_HOSTED_AGENT_PROXY_TLS_CERT_FILE=/etc/agent-proxy/listener.crt
SELF_HOSTED_AGENT_PROXY_TLS_TERMINATED_IN_FRONT=true
SELF_HOSTED_AGENT_PROXY_LOG_FILE=logs/proxy.log
```

**Port collision.** The health listener, set by `SELF_HOSTED_AGENT_PROXY_HEALTH_ADDR`, defaults to `:8081` and has to be on another port than the main listener. Return the listener to its default, `:8080`, or move the health listener. Either variable takes `host:port` or `:port`.

**Mixed TLS setup.** TLS is configured in exactly one way. TLS at the listener needs `SELF_HOSTED_AGENT_PROXY_TLS_CERT_FILE` together with `SELF_HOSTED_AGENT_PROXY_TLS_KEY_FILE`. Here the load balancer terminates TLS, so keep `SELF_HOSTED_AGENT_PROXY_TLS_TERMINATED_IN_FRONT=true` and drop the certificate line.

**Identity header not removed.** Headers that identify a user, added by a load balancer or sign-in proxy in front, belong in `SELF_HOSTED_AGENT_PROXY_STRIP_HEADERS`. The proxy removes the listed request headers before it forwards a request. Names are separated by commas, and a trailing `*` turns a name into a prefix.

**Log path and growth.** `SELF_HOSTED_AGENT_PROXY_LOG_FILE` takes an absolute path. The proxy appends to that file instead of writing to standard error, and it neither rotates the file nor limits its size. Add rotation with a tool such as logrotate, using `copytruncate`.

The revised version:

```bash
SELF_HOSTED_AGENT_PROXY_CA_FILE=/etc/agent-proxy/ca.pem
SELF_HOSTED_AGENT_PROXY_LISTEN_ADDR=:8080
SELF_HOSTED_AGENT_PROXY_TLS_TERMINATED_IN_FRONT=true
SELF_HOSTED_AGENT_PROXY_STRIP_HEADERS=X-Forwarded-User
SELF_HOSTED_AGENT_PROXY_LOG_FILE=/var/log/agent-proxy/proxy.log
```